**Claude made me a Word report early in a chat and I kept going without saving it. Is it gone?**

No, you can still get it. Files that Claude produces through code execution and file creation (the feature that generates .docx, .xlsx, .pptx and PDF files in a chat) remain available for download throughout your conversation. There is no need to save each one the moment it appears before sending your next message.

So if Claude wrote the Word report first and you then spent a while refining a spreadsheet in that same conversation, both files are still there to download. Claude's files can also be saved directly to Google Drive if you want a copy there.